**Sorting exercise: two levels of `env` restriction in Claude Code**

Claude Code restricts the `env` block of its settings files at two levels.

- **Level A:** project (`.claude/settings.json`) and local (`.claude/settings.local.json`) settings can't set the variable, so it goes in the shell, user settings, or managed settings.
- **Level B:** Claude Code reads the variable from the launch environment only and ignores it in every settings file.

Sort these five: `CLAUDE_CODE_SYNC_SKILLS`, `CLAUDE_CODE_RESTRICTED`, `CLAUDE_CODE_OAUTH_TOKEN`, `CLAUDE_CODE_WARN_DISK_FREE_GIB`, `CLAUDE_CODE_DISABLE_SUBSTITUTION_RM_PROMPT`.

**Answers**

1. `CLAUDE_CODE_SYNC_SKILLS` is level A. It sits with the variables that change how Claude Code starts or syncs, such as `CLAUDE_CODE_SYNC_PLUGINS`, `CLAUDE_CODE_PROCESS_WRAPPER`, `CLAUDE_CODE_PLUGIN_CACHE_DIR`, and `CLAUDE_CODE_PLUGIN_SEED_DIR`.
2. `CLAUDE_CODE_RESTRICTED` is level B. So are `CLAUDE_CODE_EVEN_MORE_DANGEROUSLY_SKIP_PERMISSIONS` and `CLAUDE_CODE_PROJECT_DIR_NAME`, the latter requiring v2.1.234 or later.
3. `CLAUDE_CODE_OAUTH_TOKEN` is level A, as a variable that sets your claude.ai sign-in. `CLAUDE_CODE_OAUTH_REFRESH_TOKEN` and `CLAUDE_CODE_OAUTH_SCOPES` share that rule.
4. `CLAUDE_CODE_WARN_DISK_FREE_GIB` is level B, together with `CLAUDE_CODE_WARN_MEMORY_FREE_GIB`. Both variables require v2.1.304 or later.
5. `CLAUDE_CODE_DISABLE_SUBSTITUTION_RM_PROMPT` is level B. The same holds for `CLAUDE_CODE_DISABLE_INLINE_SHELL_RM_PROMPT`, `CLAUDE_CODE_STRICT_INLINE_SHELL_RM_PROMPT`, `CLAUDE_CODE_DISABLE_MOUNTED_DRIVE_RM_PROMPT`, `CLAUDE_CODE_DISABLE_DANGEROUS_RM_TIMEOUT`, `CLAUDE_CODE_DISABLE_ULTRAREVIEW_TRUST_CHECK`, `CLAUDE_CODE_DISABLE_UNCHECKED_ACTIONS_ERROR`, and `CLAUDE_CODE_DISABLE_POWERSHELL_CMD_RM_DENY`, which requires v2.1.283 or later.

Moving a level B variable from project settings to user or managed settings changes nothing. It has to be present in the environment from which `claude` is started.